The Athena Intelligence case study, published by Anthropic, describes problems that Athena's customers in regulated industries have in common. Analysts spend the bulk of their time on repetitive, low-value tasks instead of strategic analysis. Enterprise data lives across dozens of systems and is rarely clean, with poorly documented systems, legacy formats and conflicting sources being the norm. Regulated industries also demand accuracy, transparency and auditability at every step.